"Incompatible auth server: does not support dynamic client registration" is an error you may see in Claude Code with a Model Context Protocol (MCP) server. It means the server doesn't support automatic OAuth setup through Dynamic Client Registration and requires pre-configured credentials. Those credentials come from an OAuth app that you register in the server's developer portal and then provide when adding the server.